**Q: The Claude API reference has two similar "delivery health" types for telemetry destinations. What's the difference, and how fresh are the values?**

They differ in scope. Both belong to the Claude API's beta Telemetry Destinations endpoints, and both hold the most recent delivery results that the API records for a registered OpenTelemetry destination:

- `BetaTelemetryDestinationDeliveryHealth` holds the results for a telemetry destination.
- `BetaTelemetryDestinationSignalDeliveryHealth` holds the results for one signal of a telemetry destination.

Neither is guaranteed to be current, because the values in both can lag behind the latest deliveries. A delivery that happened a moment ago may not be reflected in them yet.